Heavy deductions for mistakes can make effort a losing bet. If a Claude API agent loses more by attempting a task and slipping along the way than it gains by completing it, the highest score goes to an agent that never tries. Eval authors should examine penalties and partial credit for this outcome, in which the degenerate "do nothing" policy becomes optimal.